**Confirmed a violation, but the category Anthropic flagged doesn't describe it. Can I leave the categories empty?**

No, send `other`. In Enterprise Frontier Safeguards (beta), the response file that reports your findings on a Safety Case must list one to four values in `policy_categories` when `determination` is `violation`. Pick the ones you confirmed from the Safety Case's own `policy_categories`, such as `cyber`, or use `other` if none fits. No value can appear twice.

```json
"determination": "violation",
"policy_categories": ["other"]
```

An empty list is right only with `no_violation`. In that case you can send `[]` or omit the field entirely.